`type` and `actor.type` are open-ended values on Activity objects from the Claude Compliance API Activity Feed. The first names the kind of activity, such as `claude_chat_created`, and the second names the kind of performer, such as `user_actor`. New activity types can ship after an integration is written. A handler should pass through any value of either field that it does not recognize, and it should ignore fields it does not expect. Built that way, the integration keeps working when the new types arrive.